# Worked Example: Asking Claude About a Table in a PDF

A developer has Python code that sends `.png` images to Claude through the Claude API. Her next input is `report.pdf`, which contains a table, and she wants to know how the values in it relate to one another. Claude understands tables in a PDF and the data relationships within them, so she can send the file itself.

She adapts the image code in four places:

| Element | Image version | PDF version |
|---|---|---|
| File extension | `.png` | `.pdf` |
| Block type | `"image"` | `"document"` |
| Media type | `"image/png"` | `"application/pdf"` |
| Variable name (clarity only) | `image_bytes` | `file_bytes` |

Next she assembles the request. One user message carries a list of content blocks, the typed pieces that make up a message. The document block holding the base64-encoded PDF is first in the list, and the text block with her instruction follows it. Her helper function `add_user_message` adds the message to the conversation, and her helper `chat` sends the conversation to Claude.

```python
import base64

with open("report.pdf", "rb") as f:
    file_bytes = base64.standard_b64encode(f.read()).decode("utf-8")

messages = []

add_user_message(
    messages,
    [
        {
            "type": "document",
            "source": {
                "type": "base64",
                "media_type": "application/pdf",
                "data": file_bytes,
            },
        },
        {"type": "text", "text": "Explain how the values in the table relate to each other"},
    ],
)

chat(messages)
```

To get a short overview of the report instead, she keeps the document block as it is and changes the text block to `{"type": "text", "text": "Summarize the document in one sentence"}`.